Cache expiry is not the only reason a continued turn writes to the prompt cache again. The amount of text matters too: output generated earlier in the turn enlarges the prompt, and the last cache write can end up beyond the prompt caching lookback window. Another write follows. This is one of the growing-prompt effects of Resumable Messages, the Claude API's beta feature for resuming a paused turn.